**We wrote our fallback logic during a preview. Is it left alone?**

*I assumed `/claude-api migrate` only adds new things and ignores existing fallback code. Also, what's the stop reason check I keep hearing about?*

Existing code is in scope. The `migrate` subcommand of the `claude-api` skill updates fallback code that was written against earlier preview shapes, so logic from that period gets revised when you move to a newer Claude model. The check you've heard about is the other half of its refusal handling. The skill adds a test for this value, placed before your code reads the response content:

```text
stop_reason: "refusal"
```